"RESEARCH NOTES — NOT LEGAL ADVICE" is the header that non-lawyers see at the top of their outputs, which are written as research for attorney review. Lawyers see a different one: "PRIVILEGED & CONFIDENTIAL — ATTORNEY WORK PRODUCT". The choice between the two work-product headers applies to every output and follows from the answer to one setup question about who uses the tool day to day. That question is asked by the `cold-start-interview` skill in Anthropic's ai-governance-legal plugin, found in the claude-for-legal GitHub repository.